# Self-test: PHP, Ruby and Rust clients for Claude in Amazon Bedrock

These exercises concern the `bedrock-mantle` endpoint, Amazon Bedrock's Messages API route to Claude. Each answer follows its question.

**1. Write a PHP request to Claude Opus 5.5 in `us-east-1` with the Bedrock-specific client.**

```php
use Anthropic\Bedrock\MantleClient;

$client = new MantleClient(awsRegion: 'us-east-1');
$message = $client->messages->create(
    model: 'anthropic.claude-opus-5-5',
    maxTokens: 1024,
    messages: [['role' => 'user', 'content' => 'Hello, Claude']],
);
```

PHP's argument names are camelCase: `awsRegion` and `maxTokens`.

**2. Repeat it in Ruby.**

```ruby
require "anthropic"

client = Anthropic::BedrockMantleClient.new(aws_region: "us-east-1")
message = client.messages.create(
  model: "anthropic.claude-opus-5-5",
  max_tokens: 1024,
  messages: [{role: "user", content: "Hello, Claude"}]
)
```

Ruby switches to snake_case with `aws_region` and `max_tokens`. In either language, check the Claude Opus 5.5 criteria under Amazon Bedrock model access in the AWS console, since that model is not listed as open.

**3. You hold a bearer token and prefer the standard client. Which options do you set?**

Set the base URL to `https://bedrock-mantle.{region}.api.aws/anthropic` and supply the token as the API key. In PHP that means `baseUrl` and `apiKey` on `Anthropic\Client`. Ruby's `Anthropic::Client` takes `base_url` and `api_key`. Rust chains `.base_url()` and `.api_key()` onto `Client::builder()`.

**4. Can the clients from question 3 sign requests with SigV4, the AWS signing scheme?**

They cannot, because that path accepts bearer-token authentication alone. Signing calls for `MantleClient` in PHP, `Anthropic::BedrockMantleClient` in Ruby or `bedrock_mantle::Client` in Rust.

**5. What do you type in Claude Code to have it move a project to the newest Claude Opus model?**

```text
/claude-api migrate this project to the latest Claude Opus model
```